**Q: Writing my first PreToolUse hook in Python for the Claude Agent SDK. What's the signature, and what do I return to block a call?**

A PreToolUse hook callback is an async function taking `input_data`, `tool_use_id` and a `HookContext`. The tool's name is under the `tool_name` key of `input_data`, and its arguments are under `tool_input`. The Claude Cookbook scheduled repository reviewer blocks a call by returning a `hookSpecificOutput` object whose `permissionDecision` is `"deny"`, and returns `{}` for calls it does not deny. This shortened version denies absolute `Glob` patterns:

```python
from claude_agent_sdk import HookContext

async def deny(input_data, tool_use_id, context: HookContext):
    tool_input = input_data.get("tool_input") or {}
    pattern = tool_input.get("pattern")
    if input_data.get("tool_name") == "Glob":
        if isinstance(pattern, str) and pattern.startswith("/"):
            return {
                "hookSpecificOutput": {
                    "hookEventName": "PreToolUse",
                    "permissionDecision": "deny",
                    "permissionDecisionReason": f"absolute glob pattern: {pattern}",
                }
            }
    return {}
```